**Q: I figured that enabling citations in the Claude API just adds a few footnotes to the same plain text reply. Is that right?**

No, the response itself becomes more complex. Citations is the Claude API feature that links Claude's answer to specific parts of the documents you provide, and once you enable it with `"citations": {"enabled": True}` (Python) on a document block, you stop getting simple text. What comes back is structured data that includes citation information for each claim Claude makes.

Plan your response handling around that structure. Code written on the expectation of one plain string should be updated to read the citation information attached to the claims, such as the supporting text from your document and which document it came from.